Two different retirement labels coexisted in the Model Context Protocol (MCP) specification at the time SEP-2596 was created on 2026-04-17. "Soft-deprecated", accompanied by a note about possible removal in future spec releases, was attached to `"thisServer"` and `"allServers"`, two values of `includeContext` in `sampling/createMessage`. "Deprecated", with no removal date given, appeared in the Streamable HTTP backwards-compatibility guidance, where it described the HTTP+SSE transport.